**`runc` sandboxes and the shared kernel**

`runc` is the runtime option for self-hosted Claude Managed Agents sandboxes when the nodes can run neither gVisor nor Kata. The option covers Amazon EKS, Azure Kubernetes Service (AKS), and clusters on the `generic` platform setting. Its cost is isolation: a sandbox under `runc` shares the kernel of the node that it runs on, so it is isolated less than a sandbox under gVisor or Kata.